Tomás wrote an MCP server that should text him whenever Claude Code asks for approval to run a tool. The server connects, yet no approval request ever reaches it.

What he wants is permission relay for Claude Code channels (MCP servers that push events into a session, in research preview). Claude Code v2.1.234 and later sends permission requests only to servers it registered as channels for the session, so relay sits behind the same session opt-in and organization controls as message delivery. Team and Enterprise organizations must explicitly enable channels. Tomás also has to opt the server in with `--channels` or the development flag, and declare the permission capability in the TypeScript `Server` constructor from `@modelcontextprotocol/sdk`:

```ts
capabilities: {
  experimental: {
    'claude/channel': {},
    'claude/channel/permission': {},  // opt in to permission relay
  },
  tools: {},
},
```

He should declare it only if his server authenticates the sender.